The Amazon Bedrock pricing page, found at https://aws.amazon.com/bedrock/pricing/, is where AWS publishes pricing for Claude models on Amazon Bedrock. It is an AWS web page, hosted on the aws.amazon.com domain. Developers who call Claude through Bedrock's `bedrock-runtime` endpoint, which serves the `InvokeModel` and `Converse` APIs, can open this page to look up Bedrock pricing.